**Testing both directions of a channel with curl alone**

Checking a two-way Claude Code channel means sending messages in and watching what comes back out. Channels, which are MCP servers feeding external events to a session, are in research preview and require explicit enablement for Team and Enterprise organizations. The TypeScript sample `webhook.ts` makes both halves reachable from curl by giving its HTTP listener two routes. Incoming text goes to `POST /`. Outgoing text, whether a reply from Claude or a permission prompt, is pushed live as `data:` lines on a long-lived SSE (server-sent events) stream, which `curl -N` reads from `GET /events`.